**Still on a 4.x Opus or Sonnet?**

An application pinned to `claude-opus-4-8`, `claude-opus-4-7`, `claude-opus-4-6`, `claude-opus-4-5-20251101` or `claude-sonnet-4-6` runs on a model that can reason through a problem before answering. So does one using `claude-opus-5`, `claude-opus-5-5` or `claude-opus-5-6`, and likewise `claude-sonnet-5`, `claude-sonnet-5-5` or `claude-sonnet-5-6`. All of these Opus and Sonnet identifiers are supported models for the Claude Platform feature called thinking.